**Getting Claude's finished answer after several tool calls**

When an application only needs the answer that follows all the back-and-forth of tool requests and results, it does not have to watch the stop reason itself. The Claude SDK's tool runner (beta) carries the conversation through every tool call. In TypeScript, the object returned by `client.beta.messages.toolRunner` can be awaited, and what comes back is the last assistant message, delivered once nothing remains to execute. A single line does it, with `runner` holding that object:

```typescript
const finalMessage = await runner;
```